**The input set for our Claude app's eval grew far beyond what our product owner can read. Do we skip her review or throw cases away?**

Neither is required, because the review can be split. Give the owner a stratified sample, meaning cases drawn from each category in the set so that every kind of input is represented, and have her actually read those. Cover the remaining cases with programmatic checks. This arrangement is meant for big sets: once an eval of a Claude-powered app is well past a hundred inputs, a person won't review them all. Her sign-off still matters, so wait for her yes on the sample before you move on to deciding how outputs get graded.